**Briefing: Primary and Secondary Endpoints in Protocols Drafted by the clinical-trial-protocol Skill**

*Subject.* Anthropic's clinical-trial-protocol skill, in the anthropics/healthcare repository, generates preliminary protocols for phase 2 or 3 drug and device trials. This briefing covers what those drafts commit to testing.

*Primary endpoint.* Section 9.1, Statistical Hypotheses, pairs a null hypothesis with an alternative. H0 typically reads "There is no difference between [intervention] and [control] in [primary endpoint]". For superiority, the alternative (written Ha or H1) typically claims that a difference exists, and for non-inferiority it reads "[Intervention] is non-inferior to [control]". The protocol states whether testing is one-sided or two-sided. The typical pairing is two-sided at alpha 0.05 for superiority and one-sided at alpha 0.025 for non-inferiority.

*More than one primary endpoint.* Each endpoint receives its own hypotheses, and the protocol must specify a multiplicity adjustment.

*Key secondary endpoints.* Where formal testing is planned, their hypotheses are stated as well. The protocol also says whether that testing depends on the primary endpoint reaching significance.

*Limits of power.* Section 9.2 has the protocol declare that the sample size is powered for the primary efficacy endpoint only. It acknowledges that the study is not formally powered for multiple comparisons across all secondary endpoints. In cases of limited power, analyses of secondary endpoints may be considered exploratory and hypothesis-generating.